Approval for Claude for nonprofits, obtained by verifying nonprofit status through Goodstack, can expire. If no Claude account exists yet under the email address used for verification, the applicant must create one within 30 days of approval or else apply again. Teams already on nonprofit pricing are not affected by this deadline.